Handling more interview data at the same time is one benefit that Anthropic's case study attributes to Claude's expanded context window, meaning the quantity of input the model can work with at once. The company reported to gain this benefit is Quillit, whose Civicom-developed product uses Claude to help market researchers with qualitative research. No particular Claude version is attached to the claim.